The green confirmation after adding a signing root was enough for an engineer at a bike-share operator to close the ticket. Claude was supposed to reach the company's dock-availability tools the next morning, and nobody had yet examined the certificate issued from that root.

The connection is an MCP tunnel in Claude Enterprise, and the operator supplies its own certificates, so the tunnel's certificate requirements apply. The signing root is a certificate authority (CA). Getting a CA through the upload step is no proof that it satisfies every requirement. An intermediate CA, for instance, uploads without an error even though it is the wrong type.

The engineer should reopen the ticket, compare the CA against each CA requirement, and also check any server certificate issued from that CA.